A return value of 0 from a Zoom Video SDK for Windows call is Success, while 1 is Wrong_Usage, 2 is Internal_Error, 3 is Uninitialize and 4 is Memory_Error. Codes 5 and 6 are Load_Module_Error and UnLoad_Module_Error. After them come Invalid_Parameter (7), Call_Too_Frequently (8), No_Impl (9) and Dont_Support_Feature (10), with Unknown at 100. Every name takes the prefix `ZoomVideoSDKErrors_`, so 8 is written `ZoomVideoSDKErrors_Call_Too_Frequently`. They are the general codes of the `ZoomVideoSDKErrors` enum, listed in the partner-built Zoom plugin in anthropics/knowledge-work-plugins.